**Prompts that survive a hook's approval**

You may see a Claude Code permission prompt for a read from a network path even though your hook approved it. The same happens with an MCP tool marked `requiresUserInteraction`. It also happens with a claude.ai connector tool that your organization set to `ask`, as long as that setting reaches Claude Code in the session. In each of these cases the prompt isn't skipped by a hook returning `"allow"`.